**Worked example: a PDF that expires after one day**

A developer wants to send a PDF to the Claude API's beta Upload File endpoint, `POST /v1/files`, and needs it for only one day. The form-data body has room for both wishes: `file` carries the binary content, and the optional number `expires_in_seconds` sets the lifetime.

The lifetime is counted in seconds from the moment of upload. One day is 24 × 3600 = 86400 seconds, which falls inside the allowed range of 3600 (one hour) to 7776000 (ninety days).

```bash
curl https://api.anthropic.com/v1/files \
    -H 'Content-Type: multipart/form-data' \
    -H 'anthropic-version: 2026-10-21' \
    -H "Authorization: Bearer $ANTHROPIC_API_KEY" \
    -F 'file=@/path/to/document.pdf' \
    -F 'expires_in_seconds=86400'
```

Expiry cannot be undone. Once the 86400 seconds have passed, the file's bytes become permanently unavailable.

The stored name comes from the `filename` of the form part, and the Claude API keeps only its final path component. A part named `reports/document.pdf` is therefore stored as `document.pdf`. Had the part arrived with an empty `filename` or none at all, the name would be `unnamed` followed by the extension for the file's stored `mime_type`, when that is known.

Anthropic's example response for a file called `document.pdf` shows what the metadata of an uploaded PDF looks like. It reports `"mime_type": "application/pdf"` and `"downloadable": false`, and its `scope` object has the `type` `"session"`.